# Worked example: a control that is not attested but shows an attestation

The entry below comes from the Security posture results of Anthropic's Compliance API, which are read with `GET /v1/compliance/organizations/{organization_id}/security_posture`. Some fields are omitted.

```json
{
  "id": "oauth_conditional_access",
  "status": "not_attested",
  "rating": "not_attested",
  "current_value": null,
  "desired_state": "Completed",
  "attestation": {
    "state": "review_due",
    "attested_at": "2026-11-02T09:30:00.008771Z",
    "comment": null,
    "attested_by": {
      "type": "user_actor",
      "user_id": "user_01AbCdEfGhJkLmNpQrStUvWx"
    }
  }
}
```

The status `not_attested` belongs to manual controls and says that no attestation is in effect. It differs from `attestation_not_enabled`, which shares the `not_attested` rating but means that nobody can attest to the control.

The `state` resolves the apparent contradiction. A value of `review_due` means that the attestation's end date has come, so it no longer applies. Whenever an attestation is out of effect, `status` and `rating` are given as if it did not exist. The object still appears because it is of a kind that the response shows, which on a manual control is Completed (`completed`) or Accepted risk (`accepted_risk`). Were it in effect, the status would be `attested_completed` or `attested_accepted_risk`, each rated `passed`.

Two other states also take an attestation out of effect. With `check_passing`, the check passes and there is no risk to accept. With `setting_changed`, the check fails on a different value than the one whose risk was accepted, or the accepted risk was already recorded as ended. If several reasons apply, `check_passing` wins over `setting_changed`, which wins over `review_due`.

The attester is visible here, so the key holds `read:compliance_user_data` or `read:org_audit`. A key with neither scope gets `null` for `attested_by`. So does any key when the person's account is deleted or being deleted, or when the endpoint does not return attesters for the organization.